`GET /v1/files/{file_id}/content` is the download endpoint of the Claude Files API, and the status code it returns on failure hints at the cause. It responds with a 400 error when the target is a file that you uploaded, since only outputs created by skills or the code execution tool are downloadable. It responds with a 404 error when the file has reached its `expires_at`, the timestamp at which a file expires.